**Go LSP (gopls): What the Plugin Is and What It Offers**

Go LSP (gopls) is a plugin in the Claude plugin marketplace, where it is described as a "Go language server for code intelligence and refactoring." The name in parentheses refers to gopls, the official Go language server. The plugin integrates gopls into Claude Code for use in Go development.

The listing describes the plugin at two levels of detail. At the broader level, it provides four capabilities for Go projects: intelligent code navigation, real-time diagnostics, code completion and automated refactoring.

At the finer level, six key features are named:

1. Jump-to-definition
2. Find references
3. Comprehensive autocompletion
4. Static code analysis
5. Vulnerability checking
6. Modernization suggestions

The two lists overlap in places. Jump-to-definition and find references are both ways of moving through code, so they give concrete form to code navigation. Comprehensive autocompletion restates code completion at the feature level. Two of the features, vulnerability checking and modernization suggestions, appear by name only in the longer list, so the four broad capabilities alone do not show that the plugin offers them.

The short marketplace description names two themes, code intelligence and refactoring. Automated refactoring matches the second theme directly, while navigation, diagnostics and completion relate to the first.